**`default_headers` and `extra_headers` merge case-insensitively on 1.x**

`default_headers`, `extra_headers`, `with_options(default_headers=...)` and `ANTHROPIC_CUSTOM_HEADERS` are merged without regard to case in the `anthropic` Python SDK 1.x, so a later entry replaces an earlier header of the same name whatever its casing. Code that depended on two differently cased lines both being sent must send one comma-joined value. Header values of type `bytes` now raise and need `.decode()`.

```python
# 0.x: relied on both lines being sent
extra_headers={"X-Tag": "a", "x-tag": "b"}
# 1.x
extra_headers={"X-Tag": "a,b"}
```